**Q: We want an admin tool that can browse what's inside a memory store on Claude Platform on AWS and remove single memories. I assumed that means `DeleteMemoryStore`?**

`DeleteMemoryStore` is for deleting the entire Managed Agents memory store. Removing one memory with `DELETE /v1/memory_stores/{id}/memories/{id}` calls for `UpdateMemoryStore`.

Two IAM actions in the `aws-external-anthropic` namespace govern a store's contents. `GetMemoryStore` lets your tool list and read entries under `/v1/memory_stores/{id}/memories` and `/v1/memory_stores/{id}/memory_versions`. `UpdateMemoryStore` lets it create, update and delete memories, and also redact a version with `POST /v1/memory_stores/{id}/memory_versions/{id}/redact`. Grant those two and omit `DeleteMemoryStore` if the tool should never drop a whole store.